**Identifying Okta users by `sub` in a LiteLLM gateway**

When Claude Desktop users sign in through Okta, a LiteLLM gateway should identify each person by the token's `sub` claim, where an Entra ID setup uses `oid`. The setting that picks the claim is `user_id_jwt_field`, inside the `litellm_jwtauth` block. It sits beside `enforce_rbac: true`, under `general_settings` with `enable_jwt_auth: true`, while Okta's key URL, client ID, and issuer go under `environment_variables`:

```yaml
environment_variables:
  JWT_PUBLIC_KEY_URL: https://YOUR_ORG.okta.com/oauth2/v1/keys
  JWT_AUDIENCE: YOUR_CLIENT_ID
  JWT_ISSUER: https://YOUR_ORG.okta.com

general_settings:
  enable_jwt_auth: true
  litellm_jwtauth:
    user_id_jwt_field: sub
    enforce_rbac: true
```

You need LiteLLM Enterprise licensing, a database, and a master key for this.